**Must I wait for the idle event before returning a custom tool result?**

*My Managed Agents client holds every result until `session.status_idle` arrives, since I thought sending earlier was unsafe.*

There's no need to hold it. Claude Managed Agents (beta) lets you send `user.custom_tool_result` for an allowed call the moment `agent.custom_tool_use` arrives.

One side effect can look odd. In a session without async tools, you'll still get a `session.status_idle` event with a `requires_action` stop reason for that call. Your client can ignore it. Should you send a second result for the same call anyway, the server accepts it, but it changes nothing.